A /manager-review skill in Claude Cowork is a starting point in its first version. You refine it by telling Claude what to change, such as how it quotes your rating language or fills in your template, and then saving the updated skill. A sample request:

```
Edit the /manager-review skill with my feedback.
```

Once shared with teammates, the skill lets every people manager run the same process with the same framework, rating language and template.